A systems administrator wants a nightly check that activity logging has not been switched off for her Claude organization. So far she has kept a calendar reminder to look by hand.

A script can replace the reminder by calling the Compliance API endpoint that returns an organization's effective, enforced settings:

```
GET /v1/compliance/organizations/{organization_id}/settings
```

Within the `settings` array, `compliance_api_logging_enabled` reports whether compliance logging is on for the requested organization.

Her check needs to handle three outcomes: on, off and absent. The setting is omitted on plans without the Compliance API, so the entry may not appear at all. A script that assumes it is always present could fail, and one that records a missing entry as a reported value would be storing something the response never said.